A web developer is making his first mobile app with Expo. He has followed several old blog posts and cannot tell whether their advice still holds. He wants his agent to look up current guidance instead of working from whatever it happens to remember.

The Expo connector, listed on the Claude marketplace, includes a Docs feature for this. The listing states it in one line: "search and read the latest Expo documentation." There are two actions in it. The agent can search the documentation to find the relevant material, and it can read what it finds. The documentation in question is the latest version.

Docs is one of six key features of the Expo connector, next to devices, builds and submissions, CI/CD workflows, observability and store feedback. He gets it by choosing "Add to Claude" on the Expo listing.